**Troubleshooting: 404, 503 and 403 from Remove Plugin Installation Setting**

This entry covers `DELETE /v1/organizations/plugins/{plugin_id}/installation_settings/{target}` in the Claude Plugins API. The API is open only to Claude Enterprise organizations, excluding those with HIPAA readiness enabled, and is not offered to Claude Platform (Claude Console) organizations. The target is either `organization` or the ID of an RBAC Group, a group of members.

**404 on the first attempt.** Check two causes. The target may hold no setting of its own; for instance, a Plugin that already inherits its marketplace's default has no `organization` setting to delete. Or the Plugin may be member-owned, which also returns 404 because the endpoint removes settings from organization-owned Plugins.

**503 with `x-should-retry: true`.** A removal counts among the Plugin's installation-setting writes. When several of those writes reach the server for the same Plugin at the same time, it processes them one after another and may give this answer to some of them instead of applying them. Wait a second or two, then send the removal again. To avoid the collision, send all installation-setting writes for a Plugin one at a time.

**404 on the repeated request.** After a 503 and a resend, a 404 means the setting is already gone. No further removal is needed.

**403 with `sandbox_egress_restricted`.** This error code arrives with HTTP status 403 and is found at `error.details.error_code` in the response body. The endpoint can also return the general HTTP errors, so read that field to identify this particular error.